**I assumed that reading a tunnel's token in the Anthropic Rust SDK is a GET that returns the tunnel object. Is that right?**

No, it is a POST, and it returns a token type. The Anthropic Rust SDK (anthropic-sdk-rust) has two token methods on the beta `client.beta().tunnels()` group:

| Method | Endpoint | Returns |
| --- | --- | --- |
| `reveal_token(TunnelRevealTokenParams)` | `POST /v1/tunnels/{tunnel_id}/reveal_token` | `BetaTunnelToken` |
| `rotate_token(TunnelRotateTokenParams)` | `POST /v1/tunnels/{tunnel_id}/rotate_token` | `BetaTunnelToken` |

Call `reveal_token` to reveal the tunnel's token and `rotate_token` to rotate it. Awaiting either one produces a `BetaTunnelToken`, so code written to expect a `BetaTunnel` from these calls has the wrong type. `BetaTunnel` is what you get from `create`, `retrieve` and `archive` on the same group. The GET request you were picturing, `GET /v1/tunnels/{tunnel_id}`, belongs to `retrieve(TunnelRetrieveParams)`.